"The expanding toolkit" is a session of Code w/ Claude 2026. Its description sets out three things the session does. It walks through capabilities that have moved into the model, such as reliable tool use, context management, writing and running code, and computer use. It shows what changed from one model generation to another. It also demonstrates how these capabilities compose into agents that, in the description's words, "finish work instead of just starting it."